**Q: Need the `use` lines for the Claude Managed Agents toolset in PHP. What do I import?**

Five classes, all under `Anthropic\Beta\Agents`:

```php
use Anthropic\Beta\Agents\BetaManagedAgentsAgentToolset20260401Params;
use Anthropic\Beta\Agents\BetaManagedAgentsAgentToolsetDefaultConfigParams;
use Anthropic\Beta\Agents\BetaManagedAgentsAutoPolicy;
use Anthropic\Beta\Agents\BetaManagedAgentsWebFetchToolConfigParams;
use Anthropic\Beta\Agents\BetaManagedAgentsWebSearchToolConfigParams;
```

They cover, in order, the toolset, its default config, the `auto` permission policy, and the `web_fetch` and `web_search` tool settings. Build each one with its static `::with()` method, as in `BetaManagedAgentsAutoPolicy::with()`. These forms need PHP SDK 1.0.0 or later; earlier releases require a `type:` argument on most `::with()` calls. Under the `auto` policy a tool call can pause for approval, and your event loop has to answer it.